**`#D97757` in light and dark Claude buttons**

One color is identical across both variants of the Claude Platform OAuth (beta) sign-in and Linked billing buttons: `#D97757`. It appears against the light button's `#FFFFFF` background and against the dark button's `#141413` background, so a developer adding the dark variant doesn't recolor that part. The value is the fill of the Claude logo, and the button's inline SVG carries it as `fill="#D97757"` on the logo's `<path>` element.